**Worked example: a Windows user tries the Latest channel**

Priya sets up Claude Desktop on a new personal Windows laptop. She finds Windows among the downloads, clicks "Download," opens the file to complete installation, launches Claude from the Start menu, and signs in. A Mac user would do the same but launch from the Applications folder.

Her app begins on Stable, the default release channel. A release channel sets which version Claude Desktop gets when it updates. Stable releases are less frequent and more tested, and can trail Latest by a few days. Priya wants new features sooner, so she selects "Latest" in Settings > Desktop app, accepting a new version about once a day and possibly lower reliability.

Later she prefers reliability and selects "Stable" again. Her installed version doesn't change, because Claude Desktop never moves to an older version. One Latest update had already downloaded, and it installs when she restarts. Until a Stable version newer than hers comes out, she receives no Stable updates, not even urgent fixes that can contain security fixes. She considers reinstalling to speed things up and decides to wait, since a reinstall can put locally stored data at risk, especially on Windows.

Her older PC presents a different case. There, Release channel is grayed out because Claude for Windows was installed with an older installer. Changing the channel on that machine does require reinstalling from the Claude downloads page, so she saves everything she needs first.